A plan that fails before destroying anything can be the Anthropic Terraform provider guarding a resource. Three situations trigger this failure at plan time: running `terraform destroy` against the guarded resource, removing its resource block, and editing the configuration in a way that replaces it. The setting behind all three is `deletion_protection`. For as long as that argument is on, the provider returns an error where it would otherwise destroy or replace the resource.